**Does Anthropic publish anything for running Claude Gateway on Google Cloud, and can I put it straight into production?**

There is a published example, but it is not offered as production-ready. The `examples/gateway/gcp` directory of the anthropics/claude-code GitHub repository holds reference deployment artifacts for running Claude Gateway on Google Cloud (GCP). In that setup the upstream is Agent Platform, the service formerly called Vertex AI. Anthropic provides the files as a working example rather than a supported production deployment, and it expects you to adapt them to your own environment. Treat the directory as a starting point that shows one functioning arrangement, then change it to fit your own GCP setup.